The connect token, the server certificate, and the certificate authority (CA) are the three credentials of an MCP tunnel in Claude Enterprise whose expiry makes requests fail. The connect token admits a tunnel client, the server certificate identifies your proxy to Anthropic, and the CA signs that certificate. You can bring your own certificates in place of ones that the tunnel stack's setup component creates. In that case no setup token is needed, and the upkeep is different.